Reading through the changes in Claude Code, a QA tester spots an odd edit to a validation file and wants to question Claude about it without copying the changed lines into her message.

The pane opened by `/diff`, from Claude Code's built-in `diff` mod, gives each file an ask button. Pressing it arms that file: its hunks, the blocks of added and removed lines, travel as context with her next prompt. She presses the button on the validation file, types her question and sends it. The arming works once, so the hunks accompany that one prompt only.

If she has switched the pane to show an earlier turn's edits, she will find no such button, since a past turn's files have no ask button.